Claude Enterprise MCP tunnels give Claude a path to a private Model Context Protocol (MCP) server on behalf of an organization's members who work in claude.ai. To get access, ask your Anthropic account team. The feature is available in Claude Enterprise. Apps and agents built with the Messages API or Managed Agents use the Claude Platform research preview instead, which needs its own access and its own tunnel.